User text is sometimes only part of what a Claude app receives in a request. A file or image may be attached. Metadata or a profile about the user may come along, as may a summarized memory of earlier conversations. An agent might also be handed a container image or a workspace to run in. Taking stock of these for the flow being tested is how a builder arrives at the definition of an eval input.